A code-review bot's Claude Platform workspace writes to the company's own bucket and has the company's own encryption key attached. While drafting a runbook, an engineer asks which key she would have to disable to stop Anthropic from decrypting the Sealed Safety Data stored there.

The answer is the customer-managed key (CMEK), the key from your key management service that is attached to the workspace. When a workspace uses both customer-owned storage and a customer-managed key, Sealed Safety Data is encrypted twice. Anthropic encrypts the content under the customer-managed key before writing it to the bucket. The storage service then encrypts the stored object again under the bucket's key, which is a separate key.

Once the customer-managed key stops working, Anthropic can't decrypt that stored content, regardless of what happens to the bucket's key. Her runbook step for Sealed Safety Data names the customer-managed key.